Long grant-proposal drafts in Owen's writing assistant sometimes stop partway. His workaround is to post a fake user message saying "continue", which clutters the conversation.

His app uses a message thread, the beta feature of the Anthropic TypeScript SDK that keeps a conversation on the server, and a thread can pick up a stopped reply directly. Two conditions apply: `resumption` must be enabled and the `resumption-2026-10-08` beta must be in use. When the stopped reply has a resumption token, a `send()` with no messages resumes it:

```ts
const resumed = await thread.send();
```

There is one exception. If the reply stopped while `thread.toolRunner()`, the helper that runs the tool loop over the thread, was driving the turn, Owen calls `thread.toolRunner()` again instead of `send()`.